**The Claude call worked, so where are the citations?**

A developer enables citations on a contract, gets a successful response from the Claude API, and finds almost no supporting passages attached. One thing to inspect is the prompt. Wording in the user message or the system prompt that demands pure JSON is not rejected, unlike the structured outputs parameter `output_config.format`, which returns a 400 error alongside citations. It might instead leave the answer sparsely cited or uncited. A typical culprit is the JSON-only request "Return only a JSON object, no other text".